**Q: I've written plenty of impact assessments, so I know what goes in them. What I'd like to know is what the policy-monitor skill treats as a problem when it reads one against our AI policy.**

The `policy-monitor` skill in the ai-governance-legal plugin (anthropics/claude-for-legal) has Claude flag four things when a sweep reads an AI Impact Assessment (AIA). The first is a use case that is not in the registry, the plugin's list of approved, conditional and never use cases. The second is a use case approved with conditions that the AI policy doesn't reflect. The third is an added vendor that the policy doesn't cover. The fourth is an automated decision deployed where the policy implies human oversight.